**Q: Which apt packages for the Zoom Video SDK on Linux?**

A: The video-sdk/linux skill in the partner-built Zoom plugin for Claude, kept in the anthropics/knowledge-work-plugins repository, installs them in one command. The list covers build tools (build-essential, gcc, cmake), two development packages (libglib2.0-dev, liblzma-dev), eight XCB libraries whose names start with `libxcb-`, and libgbm1, libxtst6, libgl1, libnss3, libasound2 and libpulse0. For headless Linux, the skill adds pulseaudio as a separate install.

```bash
sudo apt update
sudo apt install -y build-essential gcc cmake libglib2.0-dev liblzma-dev \
    libxcb-image0 libxcb-keysyms1 libxcb-xfixes0 libxcb-xkb1 libxcb-shape0 \
    libxcb-shm0 libxcb-randr0 libxcb-xtest0 libgbm1 libxtst6 libgl1 libnss3 \
    libasound2 libpulse0

# For headless Linux
sudo apt install -y pulseaudio
```